**`vault_credential` type and ID prefixes (Claude API, beta)**

`vault_credential` is the value of the top-level `type` field in the example response of Retrieve a Credential, the Claude API beta endpoint that fetches one credential from a vault. In that same example, the credential's `id` starts with `vcrd_`, and the `vault_id` of the containing vault starts with `vlt_`. These are the three relevant fields:

```json
{
  "id": "vcrd_011CZkZEMt8gZan2iYPQfSkw",
  "type": "vault_credential",
  "vault_id": "vlt_011CZkZDLs7fYzm1hXNPeRjv"
}
```